**MessageStart and ContentBlockStart**

MessageStart and ContentBlockStart are the two opening event types in a Claude response stream, the series of events the API sends when streaming is enabled. MessageStart signals that a new message is being sent. ContentBlockStart marks the beginning of a new block within that message, and the block can contain text, tool use, or other content. The generated text itself follows afterward in ContentBlockDelta events.